**Q: Need to change the system prompt on a Claude Managed Agents agent. Delete and recreate?**

Update it in place with `POST /v1/agents/{id}`. An agent is a versioned config, and each update that changes it produces a new immutable version under the same ID.

Sessions already running keep the version they were pinned to at creation. New sessions that pass the agent as a plain string, such as `agent: "agent_abc123"`, get the latest version. For reproducible runs, pin a specific version by passing the object form `{type: "agent", id, version}` when you create the session.

One exception: if you manage the agent from a file with the `ant apply` CLI command, edit the file and re-run it, because an outside update makes the next `ant apply` refuse to run.